A librarian's script has just created a Zoom author talk that requires sign-ups, and she needs the address of the sign-up page for the library newsletter. Where does it come from?

In the meeting lifecycle example of the Zoom plugin, in Anthropic's knowledge-work-plugins repository, the link is read straight from the response to the create-meeting request. The example's `createMeeting` helper returns the parsed JSON, and for a meeting with registration the link is in the `registration_url` field:

```javascript
const meeting = await createMeeting(accessToken, meetingWithRegistration);
console.log('Registration URL:', meeting.registration_url);
```

Here `meetingWithRegistration` is a scheduled meeting (`type: 2`) whose settings include `approval_type: 0` for automatic approval and `registration_type: 1` so that attendees register once. The librarian keeps the returned object and copies `meeting.registration_url` into her newsletter text.